Find out which release a tunnel runs before you touch its certificates after a leak. If it is a Claude Enterprise research preview MCP tunnel, its page shows a **Beta token** or says "Use connect tokens for this tunnel", and the response calls for checking it, the version decides how you proceed. On any release before 3.0.0, the check is requested from your Anthropic account team, and certificates stay unrevoked until that point.